**New to the Compliance API here. My key reads the Activity Feed fine, but fetching chats fails with this. What am I missing?**

```text
Missing required scopes. Got: ['read:compliance_activities'] Needed one of: ['read:compliance_user_data', 'read:org_audit']
```

Your key is valid but only holds the Activity Feed scope. Reads from the chats, messages, files, artifacts, projects, sessions, organization users, user preferences and group-members endpoints need `read:compliance_user_data`, or the read-only audit scope `read:org_audit`. A key with neither receives this 403 `permission_error`.

Scopes on a Compliance Access Key can't be changed once it exists, so use a key created in claude.ai with `read:compliance_user_data` selected. In your error handling, match on the status code and `error.type`, since the message text might be reworded.